Each time a data engineer at a hospital supplier starts a new session on his multi-week pipeline rebuild, he pastes in a long, carefully worded briefing. He would like to stop maintaining it.

His rebuild is the kind of job that redesigned Claude projects are meant for. Anthropic, which released them in beta in Claude Code on September 17, 2026, says they are designed for long-running or agentic workflows, and defines those as work that takes longer than one reply and has more than one part. A project's work is done by threads, and every thread adds to and draws from a shared memory. What one thread contributes is therefore available to the others. Anthropic says this shared memory reduces the need for complex prompt engineering.